The swapped history in background compaction (beta, Claude API) is the compaction block followed by the turns that arrived while the summary was being written. It should go out on the very first request after the block arrives, not several turns later. The reason is thinking: sending the swapped history right away is how thinking produced during the wait stays valid. If thinking blocks are sent back on a model with preserved thinking, the conditions for kept thinking must also hold for those turns.